**Q: I'm building my first MCP server in TypeScript. As I understand it, a tool should give readable Markdown unless the caller asks for JSON. Is that right?**

Yes, that matches the Node/TypeScript MCP Server Implementation Guide (SDK v2), which is part of the mcp-builder skill in the anthropics/skills GitHub repository. It recommends giving the tool a `response_format` argument so that the caller picks the output format. Markdown is the default, and JSON is the alternative. In the guide's Zod input schema the argument looks like this:

```typescript
response_format: z.enum(ResponseFormat).default(ResponseFormat.MARKDOWN)
  .describe("'markdown' for readable text, 'json' for structured data")
```

`ResponseFormat` is an enum of the formats. Because the field has `.default()`, a caller can omit it, and the handler still receives a value.